Zero-argument construction of the Anthropic SDK client makes the SDK resolve credentials from environment variables or the active profile. For production workloads that reach the Claude API through Workload Identity Federation, it is recommended over explicit credentials. Ship the same container image everywhere and inject `ANTHROPIC_FEDERATION_RULE_ID`, `ANTHROPIC_ORGANIZATION_ID`, `ANTHROPIC_SERVICE_ACCOUNT_ID`, `ANTHROPIC_WORKSPACE_ID` and `ANTHROPIC_IDENTITY_TOKEN_FILE` for each environment. In Python:

```python
from anthropic import Anthropic

client = Anthropic()
```